Printing Claude's first reply before letting a Ruby tool loop finish requires advancing the beta tool runner a single turn:

```ruby
runner = client.beta.messages.tool_runner(
  model: Anthropic::Model::CLAUDE_OPUS_5_6,
  max_tokens: 1024,
  max_iterations: 10,
  tools: [GetWeather.new],
  messages: [{role: "user", content: "What's the weather in San Francisco?"}]
)

message = runner.next_message
puts message.content
runner.run_until_finished
```

When the step returns, `runner.params[:messages]` already includes the assistant message and tool result. Replacing that list outside an `each_message` or `each_streaming` block doesn't take over the history. The stepping method is `next_message`.